**Q: What reporting should I expect between batches while the Claude Code Migration Kit translates my code?**

A: At each batch gate, the prompt `prompts/04-translation-kickoff.md` tells Claude to report two things: burndown, and an estimated duration for the next step. The next step is normally the survey build. If Step 4 has dissolved into the translation loop, the estimate covers Steps 5–6 instead.

Claude gives the estimate in two units, wall-clock minutes and active-attention minutes, and bases it on the batch timings that it has just measured. Batch size is a placeholder in the prompt, shown as `[100]`.